For a bookstore's shelf-label printer, a developer needs a plain string from each Claude reply. The first attempt grabbed whatever came first in the reply and assumed it was prose, which only works when it really is.

A Claude Messages API response holds its output in `content`, a list of blocks, and each block has a `type`. With the Anthropic Python SDK, one expression selects by type:

```python
text = next((block.text for block in response.content if block.type == "text"), "")
```

The generator passes over blocks of other types, and `next` returns the `text` of the first text block. The second argument, `""`, is the result when the response has no text block, so the printer gets an empty string to test for. Only the first text block is returned. The expression also says nothing about completeness, so check `response.stop_reason` separately.